A math homework helper runs on the Claude API with thinking enabled. Its developer sees nearly the whole conversation written to cache on each turn, reported in `usage.cache_creation_input_tokens`. She has compared consecutive request bodies for two evenings, and the overlapping history matches exactly.

The model is the thing to check. Prompt caching reuses a stored prompt prefix, and some models strip thinking blocks from prior turns. When thinking is enabled on a model that does this, the cache invalidation happens server-side. Her payloads contain no divergence to find, so a payload diff cannot localize the cause. Cache diagnostics, the opt-in server-side comparison of requests on platforms that have it, cannot localize it either.

Before spending more time on diffs, she should establish two things: whether thinking is on for these requests, and whether the model she calls strips prior-turn thinking blocks. If both hold, they explain the repeated writes.